Priya runs engineering at a small tutoring company, and she wants her backend to hear about it when a lesson call begins or finishes. She would rather start from working code than from a blank file.

The Zoom plugin in the partner-built folder of Anthropic's knowledge-work-plugins GitHub repository has an example for this. Inside its rest-api skill, the file `webhook-server.md` describes what it calls a production-ready Express.js server for receiving Zoom webhook events, the HTTP requests that Zoom sends to an app's URL. The server includes two checks. CRC (Challenge-Response Check) validation answers the test request Zoom sends when a webhook URL is added or changed. HMAC signature verification confirms that requests really come from Zoom.

The file's path is `partner-built/zoom-plugin/skills/rest-api/examples/webhook-server.md`. For comprehensive webhook documentation, it sends readers to the plugin's webhooks skill.